**`unauthorized_client` from the linked billing code exchange**

`unauthorized_client`, returned by the code exchange in Claude Platform OAuth linked billing (beta), is a prompt to review your app's setup in the Claude Console. Three checks apply:

| Check | `error_description` |
| --- | --- |
| The app has an operator service account | `the client is not registered for this grant` |
| The app has a default workspace that isn't archived | Names the workspace problem |
| The operator service account is a member of that workspace | Names the workspace problem |

For the third check, pick a workspace that the account belongs to, such as the built-in one named **Default**.